On the first day of a class project, a journalism student opens a blank notebook. He plans to have Claude summarize news pages, but his first line of code fails because Python cannot find anything named `anthropic`.

He needs the Anthropic Python library, the package for calling the Claude API from Python. It has to be installed before it can be imported. In a notebook cell the command starts with a percent sign:

```python
%pip install anthropic
```

Outside a notebook, the command is `pip install anthropic`. Two more lines then import the `Anthropic` class and create the client, the object that sends requests to the Claude API:

```python
from anthropic import Anthropic

client = Anthropic()
```

The Claude Cookbook recipe for summarizing web pages with Claude Haiku starts with this setup, and it later uses the same `client` object for its `client.messages.create` call.